Short names that stick to ASCII letters, digits, underscores, and hyphens are safe to carry from Claude Sonnet 5.5 to Claude Sonnet 5.6 without renaming the MCP server. Anything outside that pattern needs a test request, followed by a rename if the Claude API answers with a 400 error. A host-and-port label such as `localhost:8080` shows the problem: the older model accepts it, but the newer one fails on the colon. This rule governs server names in the MCP connector.